Marta runs IT for an architecture firm. Several designers say the projects and skills their team used to share have disappeared, and she wants to know whether someone changed the team's group.

The Claude Compliance API's `GET /v1/compliance/activities` endpoint can answer this. Its `activity_types[]` filter accepts several activity types for RBAC (role-based access control) groups, among others:

- `group_member_removed`: one or more members were taken out of a group.
- `group_updated`: a group was changed by an RBAC admin or through SCIM provisioning.
- `group_viewed`: someone viewed a group.
- `group_visibility_updated`: the group's visibility policy changed.
- `group_project_shares_revoked` and `group_skill_shares_revoked`: the group's project or skill shares in one organization were revoked in bulk.

```http
GET /v1/compliance/activities?activity_types[]=group_project_shares_revoked&activity_types[]=group_skill_shares_revoked&activity_types[]=group_member_removed
```

The filter cannot be combined with `exclude_activity_types[]`.